**Q: Am I right that the tax scan in Zocks Advisor Intelligence only reads a household's most recent meeting?**

No, it uses much more than the latest meeting. The `tax-opportunity-scan` skill in the Zocks Advisor Intelligence plugin for Claude builds a household's full tax opportunity picture from every analyzed meeting on record. It organizes that picture across two horizons. One horizon consists of current-year items that carry deadlines, for example deferral capacity or a second plan that nobody checked. The scan is built on Zocks' structured meeting intelligence, which means it requires the Zocks MCP connection and refuses to run without it; transcript uploads and other connectors cannot substitute.